Which settings should a customer be able to edit, and which should be baked in? The maker of a self-hosted plugin for escape-room operators faces that question while building the settings screen for its Claude-written hints. The plugin calls the Claude API over raw HTTP.

Two required headers have fixed values and need no input box. `Content-Type` is set to `application/json`, and `anthropic-version`, which names the API version, is set to `2026-10-21`:

```bash
-H "Content-Type: application/json" \
-H "anthropic-version: 2026-10-21"
```

The remaining headers carry values that vary. `x-api-key` holds each operator's own API key for authentication, so it gets a field on the screen. `anthropic-beta` carries beta feature IDs and is required for beta features. `anthropic-workspace-id` takes a `wrkspc_...` ID and is required for a key scoped to the whole organization, except on Admin API requests, which refuse it.